Polling every five minutes, a script for an apartment-maintenance ticket router keeps fetching the same health result and timestamp for its Amazon S3 bucket. Its author suspects a cache.

The values simply update at specific moments. With Enterprise Frontier Safeguards (EFS, in beta), the Admin API fields `healthy` (whether the customer-owned bucket passed its latest check) and `last_checked_at` (when that check ran) are set in three cases:

1. The bucket is activated.
2. The bucket passes Anthropic's check before it is attached as `safeguards_storage`.
3. On Claude Platform, the daily check reaches a result.

If a day's check ends without a result, both fields keep their old values, so `healthy` can read `true` although the bucket has stopped working. To notice a failure, the author should instead watch for new objects under `slab/` or `safeguards-data/slab/` while requests are being sent.